The "team-of-agents effect" is the phrase Uber's Chief Information Security Officer, Philip Martin, used for a development he anticipated in an Anthropic interview published October 13, 2026. He said he can imagine a not-too-distant future in which each service has an associated agent that understands it very well. Those agents would talk to each other about the threat model, the way the services might in production. Martin predicted that this effect "will take us to the next level of efficacy."